**Who should be allowed to connect in to the Agent Proxy pod? Is leaving it open to the whole cluster OK?**

No, keep both listeners of the Claude Code self-hosted Agent Proxy narrow. Open the main listener (port 8443 in the example pod) only to your runners, or to the TLS terminator if one sits in front of the proxy. Open the health listener (port 8081) only to monitoring, probes and load balancer health checks. The pod gets no public address.

Enforce these rules with a Kubernetes NetworkPolicy, and make sure that your network plugin enforces it over both IPv4 and IPv6. If your runners are outside the cluster, one more step applies: also limit the internal load balancer's source rules to the runners' network.